When a long-horizon task returns a wrong result, two remedies are likely to apply, in Thariq Shihipar's view. One is putting more time into defining the unknowns, the places where the instructions given to Claude and the real work diverge. The other is an implementation plan that lets both the person and Claude adapt through those gaps. The Anthropic technical staff member gives this advice near the end of his July 6, 2026 field guide to Claude Fable 5.